Grace volunteers at a community library and is helping a patron who owns a laptop and has an email address but no phone that gets text messages. The patron wants to try Claude for writing a cover letter and asks whether email alone is enough to sign up.

Email alone won't do it. Claude requires phone verification for all new users, and there is no way to skip it. In this step, Claude sends a verification code by text message and the user types it in to complete the account. Creating and using a Claude account therefore depends on having a phone number that can receive that text. Grace can tell the patron that they need such a number, from one of Claude's supported locations, before the account can be created.